The workflow hardening check in anthropics/claude-agent-sdk-python covers only part of the `test-e2e` job in `test.yml`. It makes sure the job matrix's only Linux entry is `ubuntu-24.04-firewall`, the runner that filters outbound traffic. It does not look at the steps that run the tests on macOS and Windows. The repository's CLAUDE.md therefore says to keep `.github/scripts/run-e2e-firewalled-macos.sh` and `.github/scripts/run-e2e-firewalled-windows.ps1` by hand.